A scientist with roughly three hours to spend, split into sessions of a few minutes each, can work through 40 short lessons on Claude Academy. No lesson is shorter than 2 minutes or longer than 7, and the majority ask the learner to do an exercise in Claude. There is no completion badge at the end. The course with this format is "AI Fluency for Scientists," currently labeled beta.